An editor has left a small publishing house that has no central login system. The managing director removed her from the company's Claude organization and crossed the task off, assuming the scheduling app connected to Claude was handled too.

That connector uses Claude-issued auth, the beta option of Enterprise-managed auth on Claude's Team and Enterprise plans, in which Claude signs the sign-in for current organization members. Removing someone from the Claude organization stops Claude from signing them in, but the offboarding has a second step: the admin should also remove the person from the connected service itself. Existing sessions also don't end at the moment of removal. They end when the connector's access token expires or is revoked, and the connected authorization server manages that token's lifetime and lifecycle.